`Betas` needs an entry for two features of the beta tool runner in the Claude API's Go SDK, and each feature has its own value.

- `AddTools(tool)` and `RemoveTools(tool)`, which change the tools mid-run, need `anthropic.AnthropicBetaInlineTools2026_09_15`.
- `CompactBeforeNextTurn`, which replaces the history with a summary, needs `anthropic.AnthropicBetaCompact2026_09_04`.

A run that uses both features lists both values.